**Tracing artifact activity, and where the record stops**

An admin can learn that a Claude Data artifact was created, viewed, edited, or deleted, but can't read what it contained from the same record. Likewise, events for a Claude doc as a whole are available, while the edits and comments within it aren't tracked yet. This artifact-level record, covering artifacts from conversations and the Artifacts tab, comes from the Compliance API.